People read the reply, and every delimited block and outbound check lives there, so a document saved only to disk goes unseen and unchecked. That reasoning sits behind a rule in Claude for Manufacturing: each document appears complete in the reply itself, and a saved file can only be an extra copy, in Word or Excel format and never `.txt`. The skill carrying this instruction is `supplier-escape-to-alternate-source`, the chain that takes a supplier-caused quality defect through to sourcing an alternate vendor.